Choosing which cloud accounts to connect to Anthropic for Claude usage comes down to one question: should this account have the programs that the organization is already approved for? Those programs can apply once the link exists, so an account that shouldn't have them should stay unlinked. Linking grants no new program, because approval is still required program by program. Some programs also have access levels that get turned on separately for every account. These rules hold for any linked cloud account, whether on AWS, Google Cloud, or Microsoft Azure.